# Worked Example: Reviewing a Zoom Virtual Agent iOS Integration

A developer submits a Swift app that shows Zoom Virtual Agent in a `WKWebView`. The reviewer checks it against the `virtual-agent/ios` skill from the partner-built Zoom plugin for Claude, which is published in Anthropic's knowledge-work-plugins repository on GitHub. Four findings come out of the review.

**Finding 1: a missing handler.** The app registers message handlers for the exit flow and the common flow only. In the skill's integration model, handlers are registered for exit, common and handoff flows, so the reviewer asks for the handoff handler to be added.

**Finding 2: late registration.** One handler is registered only after the user has started interacting with the web content. This breaks one of the skill's hard guardrails, which requires that scripts and handlers be registered before web interaction. The reviewer asks the developer to move the registration earlier.

**Finding 3: downloads not considered.** Nothing in the code addresses downloads. The skill's guardrails include handling iOS 14.5+ download behavior where needed, so the reviewer asks whether this app needs it and, if it does, requests that the handling be written.

**Finding 4: dependence on a deprecated command.** The app relies on the `openURL` command as its main way of opening links. The skill describes `openURL` as deprecated and says to keep support for it as a fallback only. The reviewer does not ask for its removal, but asks that it stop being the primary path.

Findings 2, 3 and 4 correspond to the skill's three hard guardrails. Finding 1 comes from its integration model.